**Installing the Python library for the Claude API**

To add Claude API access to a Python project on Python 3.10 or newer, run one pip command in the project's environment:

```sh
pip install anthropic
```

pip downloads the library from PyPI, the Python Package Index, where it is listed as a single lowercase word, `anthropic`. What arrives is the Anthropic SDK for Python, which supplies the `Anthropic` client class used to send messages to Claude.